Beatriz, a bioinformatics analyst, connects Claude Code to an MCP (Model Context Protocol) server that runs slow genome queries. A single query used to tie up her session for many minutes, so she kept a second terminal open for other work.

Claude Code 2.1.212, released on July 17, 2026, changed this. MCP tool calls running longer than 2 minutes were made to move to the background automatically so the session stays usable. On that version or later, Beatriz needs no setup to benefit: once a query passes the 2-minute mark it goes to the background and she can keep using the same session. If 2 minutes is too early or too late for her queries, `CLAUDE_CODE_MCP_AUTO_BACKGROUND_MS` configures the threshold, and the same variable can disable the behavior.